A company selling a contract-review tool serves Claude through Claude Models on Google Cloud (Google managed). It has several Google Cloud projects and is about to accept the Platform Zero Data Retention terms. An engineer assumes that each project's own retention setting will decide where data is kept, and that any mistake can be reversed later.

Both assumptions are unsafe. On this platform, zero data retention (ZDR) can extend to every project linked to the company. That includes projects linked after acceptance, whether the company or Anthropic does the linking. ZDR might also reach models outside the terms, and the data retention setting on the Google Cloud project might not stop it.

The company can't undo ZDR there, and its Anthropic account team might be unable to as well. The engineer should therefore settle which projects must stay without ZDR, and involve the account team, before accepting the terms or linking more projects.